The Rust SDK for the Claude API is a software development kit from Anthropic that lets developers build with Claude in the Rust programming language. Anthropic announced on December 16, 2026 that the SDK was available, and it was released as a public beta. With it, a Rust program works with Claude through typed requests and typed responses.